Beatriz, an SDK contributor, saw her Model Context Protocol (MCP) proposal approved and expected it to reach the last stage right away. It has stayed one step short. Her working prototype sits half finished on a laptop branch that nobody else can see.

The gap is the reference implementation. Under SEP-1850, accepted on 2025-11-28, a SEP (an MCP proposal) moves `Draft → In-Review → Accepted → Final`, and reference implementations must be complete before it is marked `Final`. They must also be tracked through linked pull requests or issues. Her sponsor, the Core Maintainer or Maintainer championing the SEP, is responsible for tracking implementation progress and ensuring completion. Beatriz needs to put the work into a pull request or issue linked to the SEP so the sponsor can follow it, and then finish it. Until it is complete, the SEP cannot be marked `Final`.